**When a JWT library rejects Claude's token type**

Some JWT libraries turn away a token whose `typ` header is `oauth-wag+jwt` unless that value is explicitly allowed. This matters for anyone running an OAuth 2.0 server that issues access tokens to Claude, because the server has to take both `oauth-wag+jwt` and plain `JWT` in that header. The same library, a standard JWT or OIDC one, also needs four settings: issuer, JWKS URL, audience and expiry. Together these make up the verification of the identity token that Claude sends through a Claude Tag authorization server connection.